Henrik, a regional account manager, installs Anthropic's sales plugin from the knowledge-work-plugins repository, then finds he cannot sign in to his company's deal system or his work mailbox through it. His company uses Salesforce and Microsoft 365. Both are included connectors in the plugin, meaning links that let its skills use an outside tool, and Microsoft 365 covers Outlook, Teams and SharePoint.

Being included does not make them ready to use. An organization's admin must enable each one in Claude before people can sign in. For Salesforce, that work includes setting up the organization's Salesforce app.

Henrik's next step is to ask his admin to enable both. In the meantime the plugin's skills still work without connectors, using files he uploads or notes he pastes.